**Certificates**, on a Claude Enterprise MCP tunnel's page under **Organization settings > Tunnels** in claude.ai, is where an Owner or Primary Owner can spot a lost certificate authority (CA). When an install that used to work has run setup and a new CA from setup appears there, the CA that the install had stored is gone. The fix is to switch the install to the CA that setup added. A research preview tunnel must be on release 3.0.0 or later to use this repair.